A partnerships lead at a logistics firm wants to read the actual names before anyone is added to his Apollo.io outreach. A past list included people at the wrong companies, and he would rather catch that early.

In the Apollo plugin for Claude Code and Cowork, the `sequence-load` skill gives him that view in its fourth step. It searches for people with the tool `mcp__claude_ai_Apollo_MCP__apollo_mixed_people_api_search`, using his targeting criteria. The parameter `per_page` is set to the volume he requested, or to 10 by default. The candidates then appear in a numbered preview table:

```
| # | Name | Title | Company | Location |
|---|---|---|---|---|
```

If he asks for 20 leads, `per_page` is 20. The preview comes before enrichment and contact creation, so he can check each person's title, employer and location while the skill waits for his confirmation.